**Where cache breakpoints can go in a Claude API request**

Cache breakpoints, the markers that tell Claude's prompt caching how far to store its processing work, are not limited to text blocks. They can also be added to:

- System prompts
- Tool definitions
- Image blocks
- Tool use and tool result blocks

In each of these places the breakpoint is the same field:

```json
"cache_control": {"type": "ephemeral"}
```